**Will `/code-review` change my files, or just tell me what's wrong?**

That depends on one flag. Run plain `/code-review` in Claude Code and the review's instructions ask Claude for a report only. Add `--fix` and Claude is also asked to apply the findings to your working tree once the review is done:

```text
/code-review --fix
```

In both cases, any edit Claude makes passes through your permission mode, the session setting that governs approval of Claude's edits, and you may be asked to approve them. If you skipped `--fix` and then decide you want the changes, ask Claude in the conversation to fix what the review found.